Batching events into a single request can fail with `400` on a self-hosted Claude Managed Agents server. The trigger is a tool confirmation that shares the request with a tool result, a message, or a second confirmation. Unless the session uses async tools, where no such restriction applies, split the batch so that every `user.tool_confirmation` event goes out in a request of its own.